Dividing logged-in users by licensed users gives the activation rate, and retention in week 2 gives the return rate. With weekly actives by cohort and the days between training and a first real task, these tell an organization whether people are using Claude Cowork. How deeply they use it shows in help-session participation, touchpoints between champions (enthusiastic adopters who support peers) and users, uptake of connectors, skills, and plugins, and sessions per active user. These eight are suggested success metrics for a Claude Cowork rollout.